**Timeline of a request in the brand-voice-enforcement skill**

This sequence follows one content request through brand-voice-enforcement, a skill in Tribe AI's Brand Voice plugin for Claude Cowork.

**First, guidelines are located.** The skill has Claude check three places in order, stopping as soon as guidelines turn up. The session comes first: guidelines generated earlier through `/brand-voice:generate-guidelines` are treated as the freshest and as reflecting the user's most recent intent. The local file `.claude/brand-voice-guidelines.md` is second. Asking the user is last.

**Step 1 analyzes the content request.** Before any writing, Claude is to identify the content type (email, presentation, proposal, social post, message), the target audience (role, seniority, industry, company stage), the message pillars that apply, and specific requirements such as length, format and tone overrides.

**Steps 2 and 3 apply voice constants and then flex tone for context.**

**Step 4 generates the content.** While generating, Claude is to check whether the guidelines have an "Open Questions" section, which stores brand positioning decisions that were flagged during guideline generation and left unresolved. Content that touches one gets a note. The agent's recommendation from the open question applies unless the user specifies otherwise, and Claude is to suggest resolving the question if its impact on the content is significant.

**Step 5 validates and explains.** The skill asks for a brief highlight of the guidelines that were applied, an explanation of key voice and tone decisions, a note on areas adapted for context, and an offer to refine based on feedback.